**When a private MCP server won't connect or times out in Claude Desktop or Cowork**

An MCP server that's firewalled or on a private network can fail to connect to Claude even though Claude Desktop or Cowork runs on the user's own computer. Two fixes exist: permitting Anthropic's IP ranges through the firewall's allowlist, or, for Enterprise plans, connecting through an MCP tunnel. The cause is that traffic originates in Anthropic's cloud infrastructure, so without a tunnel the server has to be reachable over the public internet. This is how custom connectors, which use remote MCP, work.